**Briefing: ablation results from Anthropic's analytics agent**

**Method.** According to the June 3, 2026 article "How Anthropic enables self-service data analytics with Claude", Anthropic's data team settles every structural decision about its analytics skill (the markdown instructions the agent reads on demand) by ablation. It holds the offline eval set fixed, changes exactly one component and compares pass rates. A run takes an hour. Decisions made this way include which sources to expose, whether a sub-agent earns its latency, and whether two skills should be merged. Each meaningful skill edit also gets a before/after run on the relevant eval slice, and the delta goes in the PR description. The team says this catches the surprisingly common case of a well-intentioned addition making things worse.

**Main result.** The ablation the team called its most useful was a negative one. The agent received direct grep access to all of the team's dashboard, transformation and analyst-notebook SQL, thousands of files. Transcripts confirmed that it read them before every answer, and accuracy moved by less than a point in either direction. For about 80% of the questions it got wrong, the answer was in the corpus, but "answer present" did not predict "now gets it right". The team concluded that its bottleneck was structure, meaning the mapping of a question to the right entity, and not access to prior work. That finding redirected months of roadmap.

**Other negative results.** The team recommends a short list of what didn't work, so the next person does not re-run it. It shared two entries:

- Adding rounds of doc refinement past a certain point produced three net-negative iterations in a row, as docs grew longer without improving.
- Swapping the adversarial reviewer, which challenges a candidate answer's assumptions, to a cheaper model to reduce latency lost most of the accuracy wins and brought no real speedup.